Enterprise Frontier Safeguards (EFS), which Anthropic described as in public beta on November 23, 2026, provides what Anthropic calls "state-of-the-art detection of sophisticated misuse." Anthropic says EFS does this while remaining compatible with zero data retention (ZDR). As Anthropic explains the term in this context, zero data retention means that neither Anthropic nor any cloud providers retain enterprises' data.